**Briefing: Anthropic's webinar on running a sales week with Claude Cowork**

*What it is.* "How Anthropic's sales team run their week with Cowork" is a webinar that Anthropic makes available on demand. Two people from the company's own sales team demonstrate some of the Claude Cowork workflows that they use every week.

*Who presents.* Travis Bryant is Head of US Mid-Market GTM at Anthropic (GTM stands for go-to-market). Brittney Tong is a Growth Account Executive, and the speaker list gives her role as Growth GTM at Anthropic.

*The daily routine.* One workflow is a briefing, which the webinar's description also calls a "daily prep stack." It assembles a seller's data before the first meeting of the day.

*The Friday routine.* A second workflow produces the forecast. Claude Cowork pulls it from two systems, Salesforce and BigQuery, and delivers it in the format that leadership already expects.

*How the two differ.* The briefing runs on a daily rhythm and serves the individual seller who is about to go into meetings. The forecast belongs to Fridays and is shaped for the leaders who read it. Anthropic groups both among "three workflows to take back your week," the third being an overnight account-scoring routine.